The share status flow in the Zoom plugin's Windows Video SDK screen share guide sets out what an app does each time `onUserShareStatusChanged` fires. On Start, the app subscribes to the share canvas, through which the SDK renders the shared screen into a window. On Pause, it can show a "paused" UI, though that step is optional. On Resume, it re-subscribes if needed. On Stop, three actions follow: unsubscribing from the canvas, clearing the share window, and removing the share from tracking.